**`app.sendMessage` and `app.updateModelContext`**

`app.sendMessage` is the method an MCP app widget calls to inject a message into the conversation, and the `build-mcp-app` skill (`mcp-server-dev` plugin) names it the typical "user picked something, tell Claude" path. Its counterpart, `app.updateModelContext({...})`, updates context silently and produces no visible message. The skill reserves the latter for state that Claude should know about but that shouldn't clutter the chat. Both are widget-to-host methods on the `App` class from `@modelcontextprotocol/ext-apps`.

```js
app.sendMessage({
  role: "user",
  content: [{ type: "text", text: `Selected contact: ${contact.id}` }],
});
```